Some controls in a team's stand-up timer should appear only for whoever is running the call, and the header should show the meeting's title. The engineer building it as a Zoom App needs both pieces of information.

For the `inMeeting` running context, where the app sits in the sidebar of a meeting, the Zoom Apps SDK reference in the partner-built Zoom plugin (Anthropic's knowledge-work-plugins repository) shows two calls. `zoomSdk.getMeetingContext()` returns fields such as `meetingID` and `meetingTopic`. `zoomSdk.getUserContext()` returns `screenName` and `role`, and the role is `'host'`, `'coHost'` or `'attendee'`.

```javascript
// configResponse is the result of zoomSdk.config()
if (configResponse.runningContext === 'inMeeting') {
  const meeting = await zoomSdk.getMeetingContext();
  console.log('Meeting ID:', meeting.meetingID);
  console.log('Topic:', meeting.meetingTopic);

  const user = await zoomSdk.getUserContext();
  console.log('Name:', user.screenName);
  console.log('Role:', user.role); // 'host' | 'coHost' | 'attendee'
}
```

The topic fills the header, and the role decides who sees the controls.